**Forum thread: replacing a smaller model in a knowledge-base assistant**

> Our support assistant searches help articles and summarizes them in chat. It runs on a Claude Sonnet model at a high effort level. Is Claude Fable 5.1 worth testing, or is it too much model for this?

**Answer.** Put it in the comparison, specifically at `low` effort. At that level Claude Fable 5.1 is often competitive with Claude Opus and Claude Sonnet models on cost per task while scoring higher, which makes it a candidate wherever a smaller model would otherwise run at higher effort. Its gains over Claude Fable 5 appear across effort levels, though the largest come at the higher settings.

One side effect bears directly on your design. At `low`, Claude Fable 5.1 calls search and retrieval tools less often, so it may answer from memory instead of opening an article. Check your eval transcripts for that.

> Should we go to `max` to be safe?

That end has its own cost. At `xhigh` and `max`, Claude Fable 5.1 can think for longer before producing a long deliverable, which can be slow or run into `max_tokens` unless you leave room for the output. Let your evals pick the level.

> What else should we read the replies for?

Look for three writing habits that can appear on Claude Fable 5.1: prose that runs long and dense, chat replies with less structure than the content needs, and summaries that repeat an article's wording without marking it as a quotation. If your client compacts long chats into summaries, watch those as well. They can drop constraints, decisions or exact details, and the remedy is to tell the model what to preserve.